Turning on Claude Tag read-only mode doesn't freeze the list of channels that the Claude Tag API returns. The mode refuses certain manual changes in claude.ai and Slack, yet a channel can be set up as a side effect of an allowed action: the first use of Claude in the channel, saving an allowed setting on it, or adding Claude to it in Slack unless Claude is off there. The API is in beta for Claude Enterprise organizations only.